A professor who runs a housing clinic supervises eight law students, and she worries that an eviction answer or a client letter could go out before she has read it. She wants one place where finished student work stops and waits for her.

The supervisor-review-queue skill does this. It belongs to the Claude for Law School Clinics plugin (legal-clinic) in Anthropic's claude-for-legal GitHub repository. The skill is the professor's review queue: student output waits there for her approval before it goes to clients or courts. She opens it with this command:

```
/legal-clinic:supervisor-review-queue
```

From there she can see what is waiting, approve an item, edit it and then approve it, or return it to the student. The queue operates only if the clinic chose the "formal review queue" supervision style at setup. Otherwise the skill is dormant.